**Before and after hooks in the SDK browser toolset**

A driver for the browser toolset (beta, in the Anthropic Python and TypeScript SDKs) operates a browser for Claude through members, which are individual actions such as `navigate` or `get_page_text`. To run your own code around these calls, subclass the driver, override `execute`, and call the parent's `execute` from inside the override. That parent call splits the method into two parts.

The part above the parent call is the before hook. It runs after three checks: the URL policy, the file policy, and the `confirm` callback. A before hook may change the input, and the SDK does not check the changed input a second time. A URL substituted at this point is never put to the URL policy.

The part below the parent call is the after hook. It receives the result and may change it. To refuse a call from the override, raise `ToolError` in Python or throw it in TypeScript.

This Python subclass of a driver named `MyBrowser` uses both parts. `log` and `redact` are your own helpers.

```python
import time


class TracedBrowser(MyBrowser):
    def execute(self, context, name, input):
        started = time.monotonic()
        result = super().execute(context, name, input)
        elapsed_ms = (time.monotonic() - started) * 1000
        call_id = context.tool_use.id if context.tool_use else "-"
        log.info("%s %s %.0fms", call_id, name, elapsed_ms)
        return redact(result) if name == "get_page_text" else result
```

The clock starts before `super().execute(context, name, input)`. Afterward the method logs the call ID, taken from `context.tool_use.id` with `"-"` as the fallback when `context.tool_use` is missing. The last line alters the result for one member only: `get_page_text` output goes through `redact`, and every other result is returned as it came.